`Params`, the field on each batch request in the Anthropic Go SDK, holds the model, token limit and messages for one Claude call in the Message Batches API. Its type is `anthropic.MessageBatchNewParamsRequestParams`. That is a different type from `anthropic.MessageNewParams`, although most of the fields are the same, so familiar names such as `Model`, `MaxTokens` and `Messages` are filled in as shown here.

```go
request := anthropic.MessageBatchNewParamsRequest{
    CustomID: "request-1",
    Params: anthropic.MessageBatchNewParamsRequestParams{
        Model:     "claude-opus-5-6",
        MaxTokens: 16000,
        Messages: []anthropic.MessageParam{
            anthropic.NewUserMessage(anthropic.NewTextBlock("List three uses of basalt")),
        },
    },
}
```